**Q: We added Renovate to PR Steward's bot list last month and want to undo it. I deleted the line, but PR Steward is still pushing to two Renovate PRs. Why?**

Removing a bot from `bot_authors` in `.claude/skills/steward/SKILL.md` only stops PR Steward from starting on that bot's pull requests. The edit has to be on the default branch, and it can take up to five minutes to apply. This is the entry that you remove:

```markdown
steward:
  bot_authors: ["bot:renovate"]
```

Your two pull requests most likely still carry the `claude-pr-steward-watching` label, and PR Steward keeps working on any pull request that already has it. For each one, either remove that label or post this comment:

```text
@claude stop
```